A team building a coding product may want users to describe a change in plain language and see it applied to the actual files, much as code editors with integrated AI features do. That requires a model able to inspect and alter files on request, plus application code that performs those operations. The Claude feature that fits is the Text Editor Tool, set to `text_editor_20250728` for Claude 4 and later models or `text_editor_20250124` for earlier ones.